Deep into a lengthy, complicated support conversation, a chatbot built on Claude should still sound like the same character with the same style. Measures that hold it to that are the guardrail of increasing output consistency. The chatbot should also stay focused on your brand and say nothing of what rival companies sell or provide, which is the role of a competitor mention filter.